Bundle contents in Claude Tag, such as instructions, GitHub repositories, plugins, credentials, and allowed and blocked domains, can be changed through the Claude Tag API (beta, Claude Enterprise organizations only) for some Bundles and not for others. A Bundle is a named set of access that Claude uses in Slack. For those that the API can't change, edit the contents in claude.ai, which is the only place where they change.